`removed` blocks and `terraform state rm` both make Terraform let go of a Claude Tag channel or Bundle target (the attachment of a Bundle to a channel or workspace) without destroying it. With `terraform state rm`, order matters: run it before you delete the resource block. The channel's `deletion_protection` argument blocks neither method, even while it's `true`. The Claude Tag API is in beta and restricted to Claude Enterprise organizations.